**How should Claude work in channels with guests** is the Claude Tag setting that decides whether Claude answers in a channel that includes a Slack guest, or in a Slack Connect channel, meaning one shared with another company. Answering in such a channel and using a federated connection there are separate matters. For Claude to use a Federated agent access connection, such as a gateway or cloud role, the bundle that holds the connection must be attached without being limited to certain kinds of channel.